**Comparing two architectures for the same task: interactive tool loop and flattened batch request**

Suppose a Claude API application checks product listings against a supplier catalog. It can be built in two ways.

In the **interactive loop**, Claude requests a catalog entry through a tool, reads the result, and decides what to look up next. Batch processing cannot host this design, because a batch request is single-shot and offers no tool loop partway through.

In the **flattened request**, the application's own code fetches the catalog entries in advance and sends them with the listing in a single request. With no tool turns left, the request is batchable. Flattening is possible only sometimes, since the inputs have to be fetched up front.

**Cost.** Batch processing takes 50% off all tokens in a request. That includes prompt-cache writes and reads, so a shared, cached instruction prefix earns both discounts at once. The caching part is less certain than it looks, since cache hits among concurrently processed batch requests are best-effort. For a sense of scale, the worked example in Anthropic's cookbook ran its flattened version at roughly half the cost of the interactive configuration. That result gives a direction and a rough size, and it is not a guarantee for another workload.

**Quality.** The two designs do not reason alike. Moving from a loop to one pre-filled request changes how the model works through the problem, and in the cookbook example the flattened run held its pass rate less firmly than the interactive one.

**How to choose.** Treat flattening as an architecture decision and not as a parameter to flip. Run both designs against the project's eval, and compare cost per completed task alongside pass rate.